Users of a command-line commit-message helper like watching the words appear while Claude writes them. The tool achieved this by passing `stream=True` to `client.completions.create()`, a method that no longer exists once the `anthropic` Python SDK is at 1.x.

That method belonged to Text Completions, which 1.x removes. A streamed completion is ported to `client.messages.stream(...)`, and the generated text is read from its `text_stream`.

The request arguments change in the same way as for any port to Messages. The string built from `HUMAN_PROMPT` and `AI_PROMPT` becomes `messages=[{"role": "user", "content": "..."}]`, `max_tokens_to_sample=` becomes `max_tokens=`, and `stop_sequences=` is kept. If the helper pins a retired model such as a `claude-2.x` or `claude-instant-*` one, the call returns a 404 regardless of SDK version, and switching to `claude-opus-5-6` gets it running.